Android manifest intent filters must align with the format of the generated rejoin URL in apps that use the Zoom Contact Center Android SDK. That alignment is the fix given by the Contact Center Android troubleshooting guide in the Zoom plugin, a partner-built Claude plugin, for a rejoin link that opens the browser but not the app. The guide identifies the cause as a mismatch in the deep link's host or scheme.